The `scope` parameter does not belong in a Linked billing token refresh (Claude Platform OAuth, beta). The request to `https://auth.claude.com/v1/oauth/token` does include a client assertion, a JWT from your identity provider that authenticates your app. Read it from its file anew for every refresh, as this Python does:

```python
def client_assertion() -> str:
    return Path(os.environ["CLIENT_ASSERTION_FILE"]).read_text().strip()

request = {
    "grant_type": "refresh_token",
    "refresh_token": tokens.refresh_token,
    "client_id": CLIENT_ID,
    "client_assertion_type": JWT_BEARER,
    "client_assertion": client_assertion(),
}
```